# `meeting:read:list_poll_results` has no `:master` form listed

`meeting:read:list_poll_results` is the granular OAuth scope for the Zoom endpoint "List past meeting's poll results" in `granular-scopes.md`, the scope reference of the partner-built Zoom plugin for Claude (anthropics/knowledge-work-plugins). The file lists it in two forms, unsuffixed and with `:admin`. No `:master` scope appears for it, which makes it the one exception in the Polls table; the other poll endpoints there all include a `:master` form.

```
meeting:read:list_poll_results
meeting:read:list_poll_results:admin
```